A developer supporting a finance team notices that looking up an invoice yields ranked payments at once, while looking up a bill leads to a question about dates. He asks why the two differ.

According to the `tres-invoice-bill-matching` skill in the TRES Finance plugin for Claude Code, the TRES GraphQL schema embeds suggestions in invoices only:

```graphql
query GetInvoice($id: Float, $text: String) {
  erpInvoices(id: $id, freeText: $text, first: 1) {
    results {
      id invoiceNumber customerName origAmount balance dateCreated dueDate billingStatus
      integration { integratedApp companyName }
      suggestedSubTransactionMatches {
        id score confidenceTier
        subTransaction {
          id amount fiatValue
          asset { symbol identifier }
          tx { identifier timestamp platform }
        }
      }
    }
  }
}
```

For invoices, Claude uses `suggestedSubTransactionMatches` as the ranked list. The `erpBills` query does not expose that field, so for a bill Claude fetches only the metadata, such as `billNumber`, `vendorName`, `origAmount` and `dateCreated`. It then goes straight to the fallback search, which begins by asking for an approximate payment date.